The financial and valuation metrics table sits at the bottom of Page 1 in the initiating-coverage skill's report template, which is part of the equity-research plugin in Anthropic's anthropics/financial-services repository. It has nine rows, in this order: Revenue ($M), Revenue Growth (%), Gross Margin (%), EBITDA ($M), EBITDA Margin (%), EPS ($), P/E (x), EV/Revenue (x) and EV/EBITDA (x).